**We're starting several rounds of prompt iteration on a Claude app that generates HTML pages, scored by win rate. What needs locking down before round one?**

Lock the reference. In a pairwise eval, win rate means how often a judge prefers a variant's output over the baseline's, so the baseline outputs must stay fixed. Write them to disk once, for example as `baseline/ref/<id>.html`, and judge each later variant's fresh output against those files. Never regenerate them, or win rate silently changes meaning between hillclimbing rounds.

Plan for saturation too. If a variant eventually wins close to 100% and the metric no longer separates candidates, freeze that variant's outputs as a second reference. Keep the original in place, and report both win-rate columns from then on.